Claude Fable 5.1 and Claude Mythos 5.1 both come with adaptive thinking, and Anthropic's changelog describes the feature as always-on for these two models. Their thinking blocks are subject to a rule of their own: a block can be sent back only to the model that produced it or to a newer model.